Suppose a platform engineer already creates AWS KMS keys from the AWS CLI and would like the remaining work in a script too. On Claude Platform on AWS, what remains is adding the key and attaching it, permanently, to a workspace under customer-managed encryption keys (CMEK). The Claude Console isn't required for those two steps. The endpoints to call instead are listed in the IAM actions reference.